**Q: If I build a product on Claude Mythos 5.2 now, how long can I rely on it staying around?**

Until at least November 9, 2027. Anthropic's retirement commitment for Claude Mythos 5.2 reads "not sooner than November 9, 2027", which is one year after the model was released on November 9, 2026. Read that date as the earliest possible retirement, since it sets a floor and does not schedule a shutdown. The model's status is "Active (verification required)", so it is in service, but only for organizations verified through Anthropic's verification programs. The Model deprecations page on Claude Platform tracks lifecycle status and retirement commitments for every Claude model.